Claim reserves must match the probable ultimate exposure, not the best-case outcome, according to the sample claims manual for the fictional insurer Acme Insurance in Anthropic's claude-cookbooks repository. That manual gives each claims role a reserve authority limit, such as $15,000 for an Adjuster I. Raising a reserve again and again by small amounts in order to avoid authority triggers is forbidden by the manual and subject to a monthly audit. Its name for this prohibited practice is "stair-stepping."